**Questions and Answers: How Cox Communications Builds On and Reuses AI Work**

These answers reflect what president Mark Greatrex and Head of AI Eric Pace told Anthropic in a Q&A published June 25, 2026.

*Did Cox's AI work start from nothing?*
The project called The Cube shows otherwise. Pace said it sits on top of the classic machine learning and data science Cox already had, and he defined it as a set of data and AI-generated inferences about customer behavior organized in six layers.

*How many projects does Cox want?*
Pace preferred a few productive ones. "I don't need a thousand flowers to bloom, I need 10 that produce value," he said.

*What happens when two teams want the same thing?*
Cox gets people together and asks the newer team to speak with the team that already built it before starting, so that both can use it.

*Where did leadership expect the value to come from?*
Greatrex expected effectiveness to account for 70 to 80% of it, ahead of efficiency. Because Cox's services carry high margins, he reasoned that growth in volume and revenue would dwarf cost savings, and he was seeking demand generation and sales conversion.

*Could one project be repeated elsewhere in the company?*
Pace said so about the prospect-to-order agentic function Cox was building for business-to-business marketing. "We want the next three months to show us what the next three years could look like," he said. After proving the pattern, Cox would hold a template usable in any department.